The Synapse.org plugin for Claude is a way to discover and explore scientific datasets produced by collaborative research projects. According to its Claude marketplace listing, it searches Synapse for genomics, imaging and clinical data. The listing names cancer, neurodegenerative diseases and rare diseases as subject areas covered by the search, and adds "and more" to show that the list is not complete.